`Ctrl+S` stashes or restores a prompt in Claude Code. With text in the input, it stashes that text and leaves the prompt clear. Pressed again while the prompt is empty, it brings back the stashed text together with the cursor position, any pasted content, and the input mode. Because the input mode is part of what gets restored, a stashed `!` shell command returns in shell mode.